**Q: I approved a shell command, Claude Code restarted, and the command never ran. I thought an approval guaranteed it would execute?**

An approval doesn't guarantee that across a restart. Claude can receive this as the command's result:

```text
This call was not run. Claude Code could not confirm that the shell is back in the directory where it was approved.
```

The message goes on to list possible reasons. The directory may be gone or replaced, it may lie outside the directory where the session started, or it may be one that Claude Code needs approval to enter or is not allowed to examine. In a session that has been in a worktree, that third sentence can instead read `It does not keep track of that directory across a restart in a session that has been in a worktree.`